After Elias added a rule to `REVIEW.md`, automated review made far fewer comments on his payments team's clean pull requests. He is ready to call it a win and merge.

Claude Code's `/eval-builder` (public beta, v2.1.346 or later, Claude subscription) reports this as a drop in noise, the average number of comments `/code-review` makes on a healthy pull request. Healthy means only that no bug is known, so some comments that vanished may have been real bugs. Elias should ask first:

```text
Which comments disappeared after the REVIEW.md change?
```

He can also correct the score. He asks Claude to list the important comments on healthy pull requests, then labels the ones that are real bugs. Comments labeled that way don't count toward noise.